**Monthly spend limit per repository** is a row under the **Repositories** table in **Organization settings > Claude Ship**, where repository limits for Claude Code Review and PR Steward are managed. It sets one default limit for all repositories, and each repository gets the full amount. A limit set on a specific repository overrides the default. Clearing that repository's field and clicking **Save** removes its limit, and the default then applies if one is set.